Some trial participants speak a language other than English, and some cannot consent for themselves and need a surrogate. A protocol should explain how consent is obtained in those cases, along with any waivers or alterations it proposes, any special circumstances, and the general way consent will be administered. FDA-Clinical-Protocol-Template.md, supplied with Anthropic's anthropics/healthcare clinical-trial-protocol skill, gathers these topics in Section 10.1.1.2, Consent Procedures and Documentation.